**Matching a failed start to its reason code**

A host using the Claude Agent SDK for TypeScript can tell several failed starts apart. Invalid JSON in a configuration file read at startup is reported as `config_file_invalid`, added in 0.3.318. Launching with `--await-initialize` and sending something other than the initialize request as the first stdin line gives `initialize_not_first`, added in 0.3.317. A sandbox that is required but unable to run produces `sandbox_required_unavailable`, a `startup_failure_reason` value from 0.3.314.